Yusuf, a machine learning engineer, filled his workstation's drive with checkpoints while Claude Code was working unattended through a refactor. The run has stopped, and the warning on screen includes `(disk full)`.

The refactor was running under Claude Code's `/goal` command, which keeps Claude working until a completion condition is met. When Claude Code manages its own credentials, a disk too full for it to renew the claude.ai login counts as an error the user has to fix. Claude Code clears the goal and prints a warning that starts with `Goal cleared after an unrecoverable error` and shows `(disk full)`.

Recovery takes two steps. Yusuf frees space on the disk that holds the Claude Code config directory, which may not be the first disk he thinks of cleaning. Then he sets the goal again with `/goal <condition>`.